**I was under the impression that zero data retention covers every Claude Platform feature. Does it apply to agent memory too?**

That impression is mistaken. Memory stores, the beta Claude Managed Agents feature that preserves agent memory across sessions, are not eligible for zero data retention (ZDR). One exception exists: self-hosted Managed Agents under Legacy ZDR.

Managed Agents sessions are stateful resources, and their transcripts persist until you delete them. Before counting on the self-hosted exception for memory, check your platform as well. On Claude Platform on AWS, sessions on self-hosted environments can't attach memory stores, and on Claude Models on Google Cloud (Anthropic managed), memory stores aren't supported for such sessions.